Quality looks fine on a log-analysis agent's mid-tier Claude model, but each run costs more than the team likes. Their home-made rule is to try a stronger model only when the eval score falls short, so they keep adjusting effort on the same tier and never look upward.

That rule has a blind spot. A bottom-up cost sweep that finds quality fine and cost high at a lower tier never escalates, so a cheaper and better combination one tier up at low effort is never tested. One probe closes it: run the next model tier up at low effort on the same eval and compare cost and score. The hazard is supported by measured overlap between adjacent tiers' cost bands, although the blind spot itself was not observed firing in the program that measured that overlap.